Ana's repair-shop assistant condenses long troubleshooting chats, and she wants the condensed version always to list part numbers and fixes already tried.

In the beta Messages API, the `compaction` parameter turns a `POST /v1/messages` call into a request that summarizes the conversation in `messages`. Its optional `instructions` string controls how:

```json
"compaction": {
  "type": "summarize",
  "instructions": "Summarize the chat. List every part number and each fix already tried."
}
```

The string replaces the server's default summarization prompt for that request instead of adding to it, so Ana writes a complete prompt. It can be at most 16384 characters long. An empty or whitespace-only value counts as absent, so if her settings field is left blank, the default prompt is used. `compaction` cannot be combined with `context_management`.